# Questions about sizing sandboxes and checking the change

These answers apply to the `cma-sandboxes` Helm chart, which runs Claude Managed Agents self-hosted sandboxes on Kubernetes, one pod per session.

**How much CPU and memory does one sandbox take?**
It requests 0.5 CPU and 1 GiB, with limits of 2 CPU and 4 GiB. `sandbox.resources` changes these.

**How much disk?**
`/workspace` is a 10 GiB `ReadWriteOnce` volume sized by `sandbox.workspace.size`. There are also 2 GiB of scratch space at `/tmp` and 2 GiB at `/mnt/memory`, which is for the session's memory stores.

**Why do volumes remain after sessions go quiet?**
The worker stops after 30 idle minutes by default (`sandbox.idleTimeout`), but that suspend does not delete `/workspace`. The volume goes when the sandbox goes, which is when the session ends or when the dispatcher deletes it after `dispatcher.retentionDays` idle days. The default, 0, disables that deletion. To delete sandboxes after a week of idleness:

```yaml
dispatcher:
  retentionDays: 7
```

**What if I mistype a setting?**
Helm halts before contacting the cluster and names the setting to fix, because the chart treats an unknown name as an error. It halts likewise when `platform` is missing, `image.registry` is empty, only one of the two image digests is given, or `egress.cmaServer` names zero or several locations. An empty `egress.clusterCIDRs` is rejected unless `egress.clusterIsPrivate` is `true`, though `egress.mode: fqdnGke` lets that list stay empty.

**Can I preview the result safely?**
Yes. This command runs those checks and prints the objects, leaving the cluster untouched:

```sh
helm template cma oci://us-docker.pkg.dev/anthropic-public-registry/sandboxes/charts/cma-sandboxes --version <version> --namespace cma -f cma-values.yaml
```

With `platform: gke`, the sandbox template and warm pool come out at `v1alpha1`. If the cluster serves `v1beta1`, add `--api-versions extensions.agents.x-k8s.io/v1beta1`.